**Python SDK: registering a customer's S3 bucket with `external_storage.create()`**

`client.beta.organization.external_storage.create()` registers an Amazon S3 bucket that a customer holds for Enterprise Frontier Safeguards (EFS) on Claude Platform. It takes `display_name`, `user_profile_id` and `provider_config`. Pass `user_profile_id` in this call, because the profile can't be added later. The returned object exposes `id` and `status.type`.

```python
client = anthropic.Anthropic()

storage = client.beta.organization.external_storage.create(
    display_name="Example Co retention",
    user_profile_id="uprof_011CZkZCu8hGbp5mYRQgUmz9",
    provider_config={
        "type": "aws",
        "account_id": "444455556666",
        "bucket_name": "exampleco-claude-retention",
        "region": "us-east-1",
    },
)

print(f"id: {storage.id}")
print(f"status: {storage.status.type}")
```